Searching for attestation events, the records of people attesting to security controls in claude.ai, finds nothing when the organization is a Claude Console organization. The same holds when its plan is anything other than Claude Enterprise. No filter or query change will surface them, because in these two cases the Compliance API Activity Feed never records Security posture activities in the first place.